**When my request hook blocks a navigation, Claude gets told which address was blocked, right?**

No, the address is left out. With the beta browser toolset in the Python and TypeScript SDKs, your driver adds a `BetaNavigationRefused` entry (`{ type: "navigation_refused" }` in TypeScript) to `state_changes` for each navigation that the hook blocked. The SDK condenses all of those entries into one line of text for Claude, and that line includes no URL. Four refusals in a report still yield a single line.

Look for that line outside the `browser_state` block, which carries your tab report. A refused navigation isn't an API state change, so the SDK delivers it as separate text.